Three evaluations is the minimum an author should create before passing an Agent Skill for Claude on to others. Trying the Skill on a single model isn't enough either, since testing should span Haiku, Sonnet and Opus. Real usage scenarios should be part of the trials, and if team feedback is applicable, it should be worked in. Together these steps make up the testing portion of the checklist for effective Skills.